After a conference, a startup founder has a few names scribbled on a notepad: one business, one venture firm and one individual. He wants to look each of them up and get an email address for the person.

The Specter plugin for Claude, which covers research on companies, founders and investors, lists tools named for these lookups:

```
find_company
find_investor
find_person
get_person_email
get_entity_memberships
```

The three find tools are named for the kinds of entry on his notepad: a company, an investor and a person. The name get_person_email fits Specter's statement that users can find contact details. The fifth tool, get_entity_memberships, is listed by name with no description. Specter's listing says users describe what they want in plain English, so the founder can state his request that way in the conversation.